Tomás maintains a logging service for a logistics firm's back-office automation. He would rather write one parser for on-screen action records than a separate one for clicks, screen captures and scrolling.

One parser can cover the outer layer, because computer toolset tool use blocks in the Claude beta Messages API share a shape. `BetaComputerRightClickToolUseBlock`, `BetaComputerScreenshotToolUseBlock` and `BetaComputerScrollToolUseBlock` all carry `type: "tool_use"` (the default), an `id` string matching `^[a-zA-Z0-9_-]+$`, a `name` equal to the action, `toolset_name: "computer"`, an optional `caller`, and an `input`. The `input` is specific to each action, so Tomás reads `name` first and then interprets `input`.

```json
{
  "type": "tool_use",
  "id": "example_id_1",
  "name": "scroll",
  "toolset_name": "computer",
  "input": {"scroll_direction": "down", "scroll_amount": 3}
}
```

A right click would have `"name": "right_click"`, and a screen capture `"name": "screenshot"`.